# Design note: an hourly sync from the Claude for Government Analytics API

**Goal.** Copy hourly token usage from the Analytics API (read-only, beta) into the organization's own reporting tool, using `time_bucket_width=1h` with an explicit `ending_at`, which that parameter requires.

**Freshness.** The API runs one to two hours behind. Each response carries `data_refreshed_at`, the time up to which its figures run. A call made at 15:30 UTC, for instance, returns usage through 14:00. The job treats any row whose `ending_at` falls after `data_refreshed_at` as partial and schedules it for another read. A `null` in `data_refreshed_at` means no usage in the range is available yet, so the job stores nothing and tries later.

**Overwriting instead of appending.** A request to Claude enters the figures when it ends, but it is assigned to the hour in which it started. An hour that has already been read can therefore grow. The job reads recent hours again and replaces the stored rows.

**Paging.** As long as `has_more` is `true`, the job repeats the request with `page` set to the `next_page` value. All other parameters stay as they were; `limit` is the one that may change. Omitting `page` returns the first page again. On a 400 `cursor_param_mismatch`, the job drops `page` and restarts from the first page.

**Throughput.** The organization gets about 60 requests per minute and four at the same time, and all of its keys draw on the same per-minute allowance, so extra keys add no capacity. Exceeding either limit produces a 429. When a 429 or 503 arrives (`rate_limited`, `too_many_in_flight`, or `reports_unavailable`), the job waits for the number of seconds in the `Retry-After` header and then retries.